**Anatomy of `claude-logo.svg`**

`claude-logo.svg` contains a single path and serves Claude buttons that are built without HTML, as in a mobile or desktop app using Claude Platform OAuth (beta). With the path data omitted, it reads:

```xml
<svg xmlns="http://www.w3.org/2000/svg" viewBox="0 0 24 24" width="24" height="24">
  <path fill="#D97757" d="..."/>
</svg>
```

A button that uses the file takes the web button's colors and sizes. If it is resized, every measurement scales together except the border and the focus outline.